The supplier-ordering token for a restaurant group's kitchen agent lives in a config file beside the in-house "place order" tool. The developer feels safe leaving it there, having switched on gating for that tool.

Gating the call doesn't guard the file. In Claude Managed Agents (beta) with a self-hosted sandbox, a permission policy such as `always_ask` determines whether the model's call to a tool runs. It offers the tool's credentials no protection from other code on the worker's host, the machine where the group's process executes tools. Commands that the agent runs through `bash` count as such code, and they can reach the token directly without calling the ordering tool.

The fix lies in where the tool is served. A custom tool that needs `always_ask` or `auto` belongs in a process the sandbox can't reach, so the developer relocates the ordering tool there together with its token.